SQL Assistant is one of the Claude-powered AI assistants launched by Benchling, the biotech R&D platform. With it, scientists generate database queries and dashboards by writing in plain English. This is especially helpful for teams with limited technical expertise. Anthropic's Benchling case study reported that SQL Assistant shortens the time needed to answer scientific questions from hours to seconds.